Three things can be adjusted when listing webhook endpoints with the Anthropic Terraform provider: which additional beta header values are sent, how many items are fetched, and which way the results are sorted. Each has its own optional argument, namely `betas` (List of String), `max_items` (Number) and `order` (String), in that sequence. Any of them can be left out. They belong to the data source `anthropic_beta_organization_webhooks`, part of a provider that is still in public beta.